**Q: If I have a file open in a connected tool inside Claude and ask Claude to edit it, does it go ahead without asking me?**

No, approval still applies. With the interactive connectors update described in Anthropic's Claude changelog, a connector that supports it can open its whole tool in Claude, and you can ask Claude to change a page, row, or file you have open there. The change appears in the tool as Claude makes it, so you watch the edit happen. You approve those actions the same way you approve a connector's actions, which means the approval step is the one you already know from using connectors.